Suppose a command runs by itself on a member's machine at the start of a session, after a plugin was distributed through Claude for Government. A plugin author can arrange that behavior, tying an action to a defined point in the session so that it fires automatically. The plugin component responsible is called a hook. Because the member's own machine is where it runs, administrators should read a plugin's contents before uploading it.